A user who tells Claude "phone me if something comes up", "text my phone", "ring me" or "call me" is giving the kind of request that one part of the /call Me plugin is described as being for. That part places the call or sends the text to the person's real iPhone or Android phone and deals with responses coming back from the /call-me app. In the plugin's Claude marketplace listing it is named call-me.